# How to mute one Datadog monitor with a v2 downtime

A downtime in Datadog is a scheduled period that suppresses monitor notifications. The endpoint reference in the datadog-api skill, part of Anthropic's claude-tag-plugins repository, names a v2 downtime as the documented way to mute a single monitor. It marks the v1 `/api/v1/downtime` endpoints as deprecated, so every step below uses `/api/v2/downtime`.

**1. Create the downtime.** Send `POST /api/v2/downtime`. Both `scope` and `monitor_identifier` are required. To target one monitor, give its ID in place of `<id>`:

```
{"data":{"type":"downtime","attributes":{"scope":"env:prod","schedule":{"start":"...","end":"..."},"monitor_identifier":{"monitor_id":<id>}}}}
```

The other accepted form of `monitor_identifier` is `{"monitor_tags":[...]}`. Write `start` and `end` as ISO-8601 timestamps with a zero UTC offset.

**2. Confirm that it applies.** `GET /api/v2/monitor/{monitor_id}/downtime_matches` returns the active downtimes affecting that monitor. For a wider view, `GET /api/v2/downtime` lists downtimes and accepts `current_only` and `include=created_by,monitor`.

**3. Optionally post an event about it.** `POST /api/v1/events` needs only the `DD-API-KEY` header. Its body takes `title`, `text`, `tags`, `alert_type` (`info`, `warning`, `error` or `success`), `priority` (`normal` or `low`), `aggregation_key`, `source_type_name` and `date_happened`. Note the change of time format: `date_happened` is in Unix seconds, unlike the downtime schedule.

**4. Change or cancel it.** The path `/api/v2/downtime/{id}` accepts GET to fetch, PATCH to update and DELETE to cancel. A DELETE returns `204 No Content`, so add curl's `-w` option to print the status code and see whether it succeeded:

```
curl -X DELETE "${DD_API}/api/v2/downtime/{id}" \
  -H "DD-API-KEY: ${DD_API_KEY}" \
  -H "DD-APPLICATION-KEY: ${DD_APP_KEY}" \
  -w '\n%{http_code}\n'
```

Here `${DD_API}` is the API base URL, for example `https://api.datadoghq.com`.